Seth Hain, SVP of R&D at Epic, described in a Q&A with Anthropic how personal use of AI brings moments of surprise, when a person realizes what the AI is now capable of. He said that over the last five or six years those moments had started coming faster and faster, building on each other. Hain pointed to improvement in two places: the core models, and the agentic tooling, which he defined as the layer above the models.